# Four misconceptions about the code execution tool

Developers who add code execution to a Messages API request on Claude Platform sometimes bring assumptions from other tools. The model in these examples is `claude-opus-5-6`.

**"My application has to run the command and report back."** It doesn't. Commands run server-side, and their output reaches Claude during the same request, so there is no `tool_result` block to write for them.

**"A code execution call with no result means something broke."** There is one normal case for this. When Claude calls a client tool (one that your application runs) in the same turn as code execution, the API returns the code execution call without its result. Send the `tool_result` blocks for your client tools, and the missing result arrives in a later response.

**"With the tool attached, every answer is computed."** Claude replies directly to simple arithmetic, well-known math facts, simple unit conversions and translations, and requests that are factual, conversational or creative. Asking for the square root of 144 is unlikely to start a command. When a request is borderline and you want execution, say so, for instance with "run code to verify this."

**"Reusing a container keeps my Python variables."** Reuse alone isn't enough. Interpreter state such as variable bindings carries across requests in the same container with `code_execution_20260120` or later and programmatic tool calling, where sandbox code calls the request's other tools. `code_execution_20250825` offers Bash commands and file operations only. On Claude Haiku 4.5 the newer versions are accepted but act like that oldest current version, with no state persistence.